**`error` events in `shopping_agent_runtime`**

The `error` event in the anthropics/commerce-agents package `shopping_agent_runtime` arises in two ways. The runtime itself ends a turn with an `error` event carrying a plain notice when the model declines the turn, when the turn is past the context window, or when the turn showed nothing. An API or stream error is handled differently: it propagates out of `stream_turn`, the `ShoppingAgent` method that runs a turn, and the host catches it and emits the `error` event. `examples/demo_common/host.py` shows the host's side.